**Lab notes: the experiment behind Claude's cache duration advice**

**Setup.** Anthropic ran a small agent that triages bug reports and inserted pauses ahead of some turns to imitate a person's delay. It compared the 5-minute prompt cache, the 1-hour cache, and the 5-minute cache kept warm by keep-alive requests, which are extra calls that refresh the entry during a pause.

**Quality.** Accuracy did not move beyond run-to-run noise at any measured setting.

**5 minutes against 1 hour, Claude Sonnet 5.5.** With 1 turn in 20 following a pause, the two settings cost about the same within run-to-run variation. With 1 in 10, the 5-minute setting was 54% more expensive. For models other than Sonnet 5.5 and Claude Opus 5.5, prices place the break-even in the same range: cache-write multipliers are the same on every current model, and a read costs a tenth of the input price at most.

**Keep-alive, Opus 5.5 and Sonnet 5.5.** Warming suits traffic where only 1 or 2 gaps in 20 last 5 minutes to an hour and none runs beyond about half an hour. At default effort it undercut the 1-hour cache by 8% to 13% on Opus 5.5 and 8% to 16% on Sonnet 5.5. With a pause before every turn it lost, by a few percent at 6 minutes and over 50% at 45 minutes.

**Keep-alive, Claude Fable 5.2.** It saved about 4.5% to 19% with 10% of turns paused and with 6-minute pauses before every turn. Only 45-minute pauses before every turn reversed the result, by about $0.12 USD over 5 bug reports.

**Caveat.** The Opus 5.5 and Sonnet 5.5 keep-alive numbers were produced with `max_tokens: 1`. A `max_tokens: 0` request also refreshed an existing entry on Claude Fable 5.1, Opus 5.5, Sonnet 5.5 and Claude Haiku 5.5.